**Reading tunnels through the Claude API's deprecated organization endpoints**

To list tunnels through the organization endpoints of the Claude API, the request is a GET with nothing after `tunnels` in the path:

```
GET /v1/organizations/tunnels
```

Fetching one tunnel keeps the GET method and appends that tunnel's ID in place of `{tunnel_id}`:

```
GET /v1/organizations/tunnels/{tunnel_id}
```

The MCP Tunnels reference page names these operations List Tunnels and Get Tunnel respectively, and it marks each of them Deprecated.